The header `anthropic-beta: ce-plugins-2026-09-01` is accepted but not required by List Plugin Shares, an endpoint of the Claude Plugins API for Claude Enterprise organizations. A request that leaves it out must send the `anthropic-version` header. This call omits the beta header and supplies the version:

```bash
curl https://api.anthropic.com/v1/organizations/plugins/$PLUGIN_ID/shares \
    -H 'anthropic-version: 2026-10-21' \
    -H "Authorization: Bearer $ANTHROPIC_API_KEY"
```